**What the state parameter does in Zoom OAuth**

*Tutorials keep adding a "state" value to the Zoom login redirect. What is it for, and what do I do with it?*

It protects against CSRF, or cross-site request forgery. The Zoom plugin's zoom-oauth skill describes three steps. Before redirecting the user, your app generates a random state value. It stores that value in the session. When the callback arrives, the app verifies the returned state against the stored one. All three steps belong to the pattern, so sending a random value without checking it on the callback leaves the job unfinished. The skill keeps its fuller explanation in `concepts/state-parameter.md`.